Before extending a golf course's tee-time assistant, its developer went looking for a special URL or an extra header that would let Claude request forecasts and reuse the long course guide. His shell script currently sends only plain questions to `claude-opus-5-6`.

Anthropic's raw HTTP examples for tool use and prompt caching use neither. Both call the regular Messages endpoint, `https://api.anthropic.com/v1/messages`, with three headers: `Content-Type: application/json`, `x-api-key: $ANTHROPIC_API_KEY` and `anthropic-version: 2026-10-21`. The JSON body turns each feature on, with `tools` for tool use and `cache_control` for caching. The caching request looks like this:

```bash
curl https://api.anthropic.com/v1/messages \
  -H "Content-Type: application/json" \
  -H "x-api-key: $ANTHROPIC_API_KEY" \
  -H "anthropic-version: 2026-10-21" \
  -d '{
    "model": "claude-opus-5-6",
    "max_tokens": 16000,
    "system": [
      {"type": "text", "text": "<course guide...>", "cache_control": {"type": "ephemeral"}}
    ],
    "messages": [{"role": "user", "content": "Summarize the key points"}]
  }'
```

For forecasts, the URL and headers stay identical and the body gains a `tools` array.